**`comments_status`: `unavailable`**

`unavailable` is a value of `comments_status`, the field that tells whether attestation comments were read in a Claude Compliance API security posture response (`GET /v1/compliance/organizations/{organization_id}/security_posture`). It means that comments could not be read for this particular response. A later request may succeed. Some causes persist, however, such as when the organization's customer-managed encryption key cannot be used.